**Q: What's the call to get a token count for a Claude request? Python.**

Use `client.messages.count_tokens()`. It is a single Claude API call that takes the same `model` and `messages` as the request you plan to send, and it returns the number of input tokens in that request.

```python
count = client.messages.count_tokens(model="claude-opus-5-5", messages=messages)
print(count.input_tokens)
```

For a PDF summarizer, `messages` would hold the user's PDF plus the line "Please summarize this document." Pass the model that will actually write the summary, since Claude models don't all split text into tokens the same way. One limitation applies: files sent by URL or by file ID can't be counted, so give them to this call as base64.